**Worked example: a failed build handled by CircleCI's Chunk**

Chunk is CircleCI's autonomous maintenance agent, built with Claude. This example follows one illustrative task through it.

1. **The task starts.** A developer sees a failed build and asks Chunk to fix it. That is a user-initiated task, one of three kinds. Tasks can also trigger automatically, as with periodic runs to fix flaky tests, or arrive as ad-hoc prompts typed into Chunk's chat interface.

2. **An environment is created.** The customer's CI configuration already describes the build environment. Chunk uses that description to spin up the environment as a sandbox, so Claude has the right dependencies and tools.

3. **Context is supplied.** Because this is a build failure, Claude receives the logs. Had the task concerned tests, it would have received results from previous runs.

4. **A fix is written and checked.** Claude generates a change, and CircleCI pipelines validate it.

5. **A failure is retried.** Suppose the pipeline rejects the first fix. Claude reattempts, and the new change goes through validation again.

6. **The result is delivered.** The developer gets a pull request that is already "green." The CI pipeline acts as attestation that testing, linting and static analysis standards have been met.

Taken together, the steps form a closed loop from a natural language task to a validated pull request.

Among its results, Anthropic's case study of CircleCI reports that analysis time for one large enterprise customer fell from 14 hours to 18 minutes. That team had previously waited until the following morning to learn whether a change was safe, and it began getting the answer in minutes.